**A minimal curl call for listing spend limit increase requests**

```bash
curl https://api.anthropic.com/v1/organizations/spend_limit_increase_requests \
    -H 'anthropic-version: 2026-10-21' \
    -H "Authorization: Bearer $ANTHROPIC_API_KEY"
```

This shell command lists an organization's spend limit increase requests through a beta organization endpoint of the Claude API, using no query parameters. It sends two headers. One passes `$ANTHROPIC_API_KEY` as a Bearer credential in `Authorization`. The other carries the string `2026-10-21`; it is the `anthropic-version` header, which the List Spend Limit Increase Requests endpoint treats as optional.